**Q: No agent on our self-hosted Claude Managed Agents install can complete a turn, not even a one-line greeting. Model calls go out through an internal gateway. What do I look at before anything else?**

Look at two values: the model gateway's address and its credential. The model gateway is the service that your self-hosted server sends its model calls through, and those two values are the first check when every turn fails.

If both are correct, open the gateway's own log. A gateway that refuses part of the request has to be brought in line with the model gateway requirements for self-hosted Claude Managed Agents. A gateway that refuses streamed calls also makes every turn fail for as long as streaming is on.